**PEM certificate and key files for mTLS in Claude Desktop on 3P**

The PEM certificate and private key files are what Claude Code reads when Claude Desktop on third-party (3P) sessions connect to a gateway that requires mutual TLS (mTLS). Limit read access on these files to the users who run Claude Desktop on the device. Give each device its own certificate, because commands in a Code session may be able to read the files. If the key can't be exported from the operating system's certificate store, issue a separate certificate as files.